**Recipe: a stratified random train/test split in Python**

Use this when an eval for a Claude API application will be hillclimbed with a split: an analyzer studies the train cases to propose fixes, and the test cases are held out. The plain Python below assumes each case is a dict with `id` and `tags`, and that `baseline` maps an `id` to its mean baseline score.

```python
import random
from collections import defaultdict

def draw_split(cases, train_fraction, seed):
    strata = defaultdict(list)
    for case in cases:
        strata[case["tags"][0]].append(case)
    rng = random.Random(seed)
    train, test = [], []
    for group in strata.values():
        rng.shuffle(group)
        cut = round(len(group) * train_fraction)
        train += group[:cut]
        test += group[cut:]
    return train, test

def means_agree(train, test, baseline, noise):
    def mean(cases):
        return sum(baseline[c["id"]] for c in cases) / len(cases)
    return abs(mean(train) - mean(test)) <= noise
```

**Draw.** `draw_split` never receives a score. Cases are grouped by `tags[0]` and shuffled, so both halves represent one population.

**Check.** Call `means_agree` at baseline. If the train and test means differ by more than noise, draw again before round 1.

**Avoid sorting by score.** Filling train with the worst-scoring cases causes two problems. The analyzer meets nothing but pathological examples, so its fixes aim at the tail and miss the population. And cases picked for low scores drift upward on a re-run by chance alone, which is regression to the mean. The telltale result is a solid train gain next to a held-out set that does not move.

**Still study failures.** A random draw does not stop the analyzer from concentrating on what went wrong. It remains free to focus on the failing cases within train.